Researching, analyzing and designing without switching tools is the workflow benefit named in Gamma's Claude Marketplace listing. One route is creating content directly from Claude, which is done with the Gamma connector. The other route is programmatic content generation, which is done with the Gamma API. Both belong to Gamma, a visual communication platform powered by Claude.